The sample run in the Claude Cookbook knowledge graph guide, published March 23, 2026, scored entity extraction by `claude-haiku-5-5` on two Wikipedia summaries against hand-labeled gold names. "Apollo 11" reached F1=0.78 with precision 1.00 and recall 0.64. "Neil Armstrong" reached F1=0.55 with precision 1.00 and recall 0.38. After entity resolution with `claude-sonnet-5-5`, which merges name variants into canonical names, recall stayed at 0.64 and 0.38.